To attach a workspace to a federation rule through the Claude API, a client sends a `POST` request to `/v1/organizations/federation_rules/{federation_rule_id}/workspaces`. Authentication has one strict condition: the credential has to be an OAuth access token scoped to `org:admin`, and an Admin API key is not accepted. This beta operation is called Add Federation Rule Workspace.